# Reference: Reading Your Skills List in Claude (Team and Enterprise)

Skills give Claude specialized knowledge and workflows. On Team and Enterprise plans, the list at Customize > Skills is split into three sections according to where each skill came from.

| Section | Contents | How you start using one |
|---|---|---|
| Personal skills | Skills you created or uploaded | Toggle it on or off |
| Shared with you | Skills colleagues shared with you directly | Toggle it on, since it stays off until you do |
| Organization skills | Skills published to the organization or provisioned by your owner | Install it from the directory instead of enabling it from the list |

## A grayed-out skill

Gray means that someone shared the skill with you, or with a group you belong to (group sharing is Enterprise-only), and you haven't enabled it yet. When a colleague shares with specific people, their name appears as the owner, and the share creates a link that opens the skill for the people it's shared with. To activate a directly shared skill, find it under Shared with you and toggle it on.

## Limits on a shared skill

- **Editing:** You can't change the contents, because shared skills are view-only. Enabling and using the skill are allowed.
- **Updates:** When the creator revises the skill, you receive the newer version automatically the next time you use it.
- **Access:** The creator may remove you at any time. Leaving the organization ends your access automatically.